The Claude Cowork EDR sensor beta covers local Cowork sessions in Claude Desktop on macOS and Windows. It applies on Team and Enterprise plans and through Amazon Bedrock, Google Cloud, or Microsoft Foundry. Announced on November 2, 2026, the beta lets admins run their endpoint detection and response (EDR) sensor inside the virtual machine where Cowork runs code.